Looking at a run time of 45 in an export, an industrial engineer assumes that it must be minutes because 45 hours seems too long. The file has no label to confirm it.

The data-consolidate skill (Claude for Manufacturing plugin) does not make that assumption. It records each time on routings, the planned operations for a part, and on actuals, the time booked against them, in its source unit with the unit named. Minutes or hours are read from the header or a unit column and never from the size of the number. Where a unit is undeclared, or a routing states minutes while the actuals for the same operation state hours, both rows are flagged and no conversion is computed into the dataset. One exception exists: the backflush check, which compares actual run hours with the routing's standard, may convert for its own comparison, and it prints that it did.